An IT technician, Marek, is preparing machines for three new engineers who all prefer working in a terminal. One has a Mac managed with Homebrew, one runs Linux, and one uses Windows PowerShell. He needs the right line for each.

Claude Code has a terminal install command for each of these setups. On macOS, Linux or WSL:

```
curl -fsSL https://claude.ai/install.sh | bash
```

In Windows PowerShell:

```
irm https://claude.ai/install.ps1 | iex
```

With Homebrew:

```
brew install --cask claude-code
```

The Linux engineer gets the `curl` line, the Windows engineer gets the `irm` line, and the Mac can take either the `curl` line or the Homebrew one. To confirm that each installation worked, Marek runs the same check on all three machines:

```
claude --version
```